Nadia manages a billing product and plans everything in rows and columns. When she pitches a new screen, her teammates squint at a table and ask what it would look like. Her colleague Tom, a backend engineer, has the opposite trouble: he can picture an admin panel but dreads an afternoon of CSS styling.

Both cases appear in Anthropic's case study on Figma. Alex Mullans, a product manager at Figma, observed: "Product managers who think in spreadsheets and data tables can now create visual prototypes to communicate their ideas. Engineers can quickly mock up interfaces without spending time with CSS." He was describing what Claude makes possible.

The route is Figma Make, a tool powered by Claude. Nadia or Tom can type a prompt describing what they want, or copy in a mockup from Figma Design, and Claude turns it into a functional prototype.